YMCA South Australia used Claude when a new fitness studio launched at one of its recreation centres. Within days, Claude produced email sequences, social media content, a marketing plan with competitor analysis, and website copy. The Claude case study says this work would normally take the marketing team weeks, and that it was delivered at a quality needing minimal revision. The team was freed to focus on the launch itself rather than content production.